# Worked example: personal connectors in a shared Slack thread

Priya tags Claude in a team channel through Claude Tag, which runs Claude in Slack, and asks for a summary of material that only her own connected tool can reach. Two kinds of access exist in this channel. The channel has a connector to an issue tracker, added by an admin. Priya also has personal connectors.

**Priya's request.** Claude uses her personal connectors only after she allows it, and only for her own task. The work runs with her permissions and is recorded under her name.

**Marco adds context.** He replies in the thread with an opinion on what the summary should leave out. Claude Tag is designed to take direction from the connector's owner, so Marco's message counts as information for Priya's task and not as an instruction.

**Marco makes his own request.** He asks Claude, in the same thread, to look up a ticket. That request runs with the channel's own access and doesn't use Priya's connectors. The tracker lookup is open to him because a channel connector's credential belongs to the agent identity and is shared by everyone in the channels where it applies. Whatever that tracker account can read or write is available to Marco, Priya, and every other member. Had he asked for something reachable only through Priya's connectors, the channel's access would not include it.

**The result.** On the Enterprise plan, an admin can require the user's review of every result before it posts. With that requirement on, Priya sees the summary before it appears in the thread.

**Stopping.** If Priya changes her mind partway through, she tells Claude in the task's thread to stop.